**Where each component of a directory plugin goes**

Sub-agents, slash commands, skills, and hooks for a Claude Desktop on 3P organization plugin follow the Claude Code plugin format and live in `agents/`, `commands/`, `skills/`, and `hooks/`. MCP servers go in `.mcp.json`, the manifest is `.claude-plugin/plugin.json`, and the version that triggers updates sits in `version.json`, for example `{"version": "1.2.3"}`.

```text
org-plugins/
└── code-reviewer/
    ├── .claude-plugin/
    │   └── plugin.json
    ├── version.json
    ├── .mcp.json
    ├── agents/
    ├── commands/
    └── skills/
```

The folder holding them, here `code-reviewer`, supplies the canonical name and counts as one plugin in the system-wide `org-plugins/` directory.